The fixer post-write check is a rule in `prompts/05-survey-build.md`, the survey build prompt of Anthropic's Claude Code Migration Kit. After a fixer (a worker that patches build errors) writes a file, the output of this command must equal the `todos=` value in the file's PORT STATUS trailer:

```
grep -c 'TODO(port)' <file>
```

The count is to be redone mechanically, never narrated. The prompt cites Run 3, which shipped a trailer claiming todos=1 where grep said 2, and concludes that "the grep is the receipt, the trailer is the claim."